Three symptoms share one cause after an upgrade of self-hosted Claude Managed Agents from 0.16.0 or earlier: an existing agent runs at standard speed without any error, the agent can't be saved, and a session's model can't be overridden as intended. They appear for agents on Claude Opus 4.8, and for agents on any model served through a `bedrock-invoke` model gateway, Microsoft Foundry, or Amazon Bedrock, when those agents use fast mode but haven't been updated to meet its requirements.